**We run a lookup assistant at `low` and a report writer at `xhigh`, both on Claude Fable 5.1. What should each team watch for?**

The lookup team should monitor tool use. At `low` effort, Claude Fable 5.1 calls search and retrieval tools less often, so it may answer from memory where you expected a search. The report team should watch duration and the output limit. At `xhigh`, and at `max` too, Claude Fable 5.1 can think for longer before it writes a long deliverable. Such requests can take a long time or hit `max_tokens`, and the remedy is to leave room for the long output. Both behaviors are tied to the effort level, the setting that trades off intelligence, latency, and cost.